# Worked Example: Revising an Onboarding Help Article

The invented draft below opens a help article for new users. The revision applies guidance from the brand-review skill (`/brand-review`) in Anthropic's Marketing plugin.

**Before:** "Signup NOW!!! Then login and setup your account... even a noob can do it."

**Channel.** The skill wants support and help docs to be clear, patient and step-by-step. Other channels in its guide differ: sales collateral is confident, benefit-driven and specific, press releases are formal, factual and newsworthy, and error messages are empathetic, helpful and blame-free.

**Situation.** Onboarding should be welcoming, encouraging and clear. Had the article announced bad news such as a price increase or deprecation, the target would be honest, respectful and solution-oriented. A competitive comparison would need to be confident but fair, fact-based and not disparaging.

**Voice.** Suppose the brand has adopted the skill's sample attribute, "Approachable": friendly, clear, jargon-free and welcoming to beginners and experts alike, but not dumbed-down, overly casual or lacking substance. The "noob" remark fails that definition.

**Terms.** All three actions are verbs, so the skill's preferred terms list calls for "sign up", "log in" and "set up". "Signup" is the noun form, and "login" and "setup" are noun/adjective forms.

**Punctuation.** The skill limits exclamation marks and never allows more than one. It avoids ellipses in most professional contexts and replaces ALL CAPS with bold. The draft has no emoji, which fits the advice of minimal or none in professional channels; on social channels they are used where appropriate.

**After:** "Welcome. First, sign up. Next, log in and set up your account."